**Decision guide: `openshell` or `openshell-policy`?**

Two quickstarts in anthropics/claude-quickstarts run Claude Managed Agents sessions in NVIDIA OpenShell sandboxes. In `openshell`, all sessions share one `policy.yaml`. The directory `managed-agents/self-hosted-sandboxes/openshell-policy` builds on it as a reference for several kinds of agents, adding a signed ceiling on each kind's network access, a proof that policies stay under it, and a record of what happened.

Choose `openshell-policy` when these conditions describe your team:

- You run several kinds of agents on sandboxes that you host.
- The person who decides their limits is not the person who operates them.
- You must show afterwards that the limits held.

Its README says to look elsewhere in three cases:

- One static `policy.yaml` covers your agents. `../openshell` already does that.
- Your sandboxes run on more than one host.
- Your agents' risk lies in MCP servers or web tools, which never pass through a sandbox.

Count the cost of ownership next. Adopting the quickstart means taking on about 3,900 lines of Python in `src/agentpolicy/`, an 80-line hook and the policy files. The poller, the sandbox lifecycle and the token handling still come from `openshell`, because the policy layer attaches to `../openshell/on-work.sh` through that script's policy hook, `ON_WORK_HOOK`.

To evaluate it, try the demo, which shows the Discover (staging) phase on a single laptop. It depends on having run `../openshell/` beforehand, since that step installs OpenShell 0.1.2 and checks for Docker, `jq` and the `ant` CLI, and it adds a requirement of Python 3.11 or later. You can use the gateway that `../openshell` installs, or run the gateway in Docker where OpenShell's binaries cannot run. By the README's account, only the Docker route has carried the whole demo from start to finish.